**How to prepare the folder and first prompt for an "Ask the Company" agent in Claude Cowork**

These steps start an internal question-answering agent for engineers in Claude Cowork.

1. **Collect the reference files.** Drag your service catalog export, team directory, glossary and "where to find things" onboarding doc into one folder. An example folder, `Platform / ask-company`, holds `service-catalog.yaml`, `glossary.md` and `team-directory.md`.
2. **Give Claude access to the folder** in the Claude desktop app. The files become the agent's routing table, meaning the material it consults before searching anywhere else to learn where to look and who to point to.
3. **Create a project from the folder.** The catalog and ground rules then stay attached as the agent evolves.
4. **Send the prompt.**

```text
Build an internal "ask anything" agent for engineers. When someone asks "how do I get a staging API key," "what owns the orders table," or "why did deploys slow down last month," find the answer across our systems, cite the source, and tell them who to ask if you're not sure. Get one good answer first, then turn it into a shared skill.
```

The three quoted questions are a how-to, an ownership lookup and a "why" about a metric, one example for each type that engineers actually ask. The citation instruction makes every answer verifiable, because engineers trust a link more than prose. The instruction about who to ask gives Claude a fallback when it is not confident: asking for "the owning team or channel" gets the engineer a pointer to follow up on instead of a guess to verify.